**Always ask and Blocked for Microsoft 365 connector tools**

**Always ask** and **Blocked** are organization-wide limits for tools in Claude's Microsoft 365 connector on Team and Enterprise plans. **Always ask** was previously named **Needs approval**. With it, Claude asks at least the first time it uses the tool in a conversation, and members can't choose **Always allow** for that tool. **Blocked** goes further: Claude can't use the tool through this connector for any member.